Summary and reply are two billing items when compaction at a token threshold runs on the Messages API. Compaction summarizes the conversation once the prompt reaches a token trigger, and each of the two parts is priced by the size of its own prompt. That matters on Claude Haiku 5.5, where prompts over 100,000 tokens fall under long context prices. When Anthropic tested the default 150,000-token trigger on Claude Haiku 5.5 on October 21, 2026, all 3 summaries in every session came from prompts over 100,000 tokens, and so did 15 of the session's 45 replies.